**Glossary: terms around Ramp's Inspect agent**

Each entry reflects statements made in Anthropic's Office Hours with Boris Cherny interview with Ramp CTO Rahul Sengottuvelu and Staff Software Engineer Austin Ray.

**Inspect.** Ramp's internal background agent. Sengottuvelu said employees can point it at a support ticket to solve, a GitHub issue to fix, or a Sentry error, Linear ticket or Zendesk ticket to look at.

**Per-PR VM.** The virtual machine that comes with every pull request (PR) under Inspect. It stays running for a little while, which lets people take over sessions and collaborate.

**Multiplayer.** Sengottuvelu's word for Inspect's shared sessions: "it's all link based. It's all multiplayer."

**Local dev.** Development on one's own machine, which people sometimes feel the urge to return to. Ramp tries to give Inspect whichever extra tool, repo or dependency keeps them a little further in the background. Sengottuvelu said the project is not fully finished.

**Inspect abstraction.** The layer maintained by the Inspect team, which Sengottuvelu called a bedrock for a lot of Ramp's automations. The building of those automations has been very decentralized.

**Competing harnesses.** Alternatives that exist at Ramp alongside Inspect. Sengottuvelu said Ramp is okay with them and wants more. The approach is to build a great product so that other teams are incentivized to build on it, not to prevent anybody from doing what they want.

**Claude Tag.** A tool that Boris Cherny, creator of Claude Code, raised after saying that Anthropic has really similar tools internally. He said it sounds pretty similar to Inspect, being multiplayer, proactive and in Slack, and that it has taken over a lot of special-purpose bots.